**Q: Surely an open review pauses the expiry clock? My team is sometimes slow with Safety Cases, and I was about to set `ReviewExpiryDays` to something small.**

It doesn't pause. With Enterprise Frontier Safeguards (beta) customer-owned storage on Amazon S3, `ReviewExpiryDays` (`review_expiry_days` in Terraform) sets how many days pass before Safety Case files and your team's responses expire, and a file expires on that schedule even when its review isn't complete. A small number combined with slow reviews can therefore expire a file that your team is still working on. Ask your Anthropic account team before you set a low number. The default is 2,555 days, about 7 years.